Narrowing Claude Enterprise user activity to one project removes the ability to see how many distinct skills a person used in chat. Recording that gap as 0 would be wrong, since the number is unavailable and has not been reported as zero. The Claude Enterprise Analytics API marks this case by setting `distinct_skills_used_count` in `chat_metrics` to `null`, the value it uses for any unavailable field inside a per-product metric object.